The Airwallex Developer Model Context Protocol (MCP) server, a connector for integrating with the Airwallex Platform using Claude, lists 12 tools in the Claude marketplace. In the order given there, they are:

- `create_transfer`
- `list_transfers`
- `simulate_transfer_result`
- `list_beneficiaries`
- `get_fx_quote`
- `list_global_accounts`
- `get_balances`
- `simulate_create_deposit`
- `create_payment_link`
- `list_payment_links`
- `search_public_docs`
- `read_integration_best_practices`